Three entries are enough to give `claude-opus-5-6` the context for a question about something said earlier: the user's introduction, the assistant's greeting, and the follow-up. All three travel in one request, because the Claude API keeps no history between calls unless a message thread is used.

```typescript
const messages: Anthropic.MessageParam[] = [
  { role: "user", content: "My name is Alice." },
  { role: "assistant", content: "Hello Alice! Nice to meet you." },
  { role: "user", content: "What's my name?" },
];

const response = await client.messages.create({
  model: "claude-opus-5-6",
  max_tokens: 16000,
  messages: messages,
});
```

The Claude TypeScript SDK type that describes this array is `Anthropic.MessageParam[]`.